**Claude called `wait` with `timeout_seconds` of 90. Will the API notify me after 90 seconds, or do I run the timer?**

You run it. With async tools on the Claude API, neither limit is enforced for you. `timeout_seconds` is an optional input that Claude sets to limit one wait, and the API doesn't act on it. `max_wait_seconds`, which you set on the wait tool's entry, is only told to Claude.

```json
{ "type": "wait_20261101", "name": "wait", "max_wait_seconds": 600 }
```

Your application uses the smaller of the two values. With the entry above and a `timeout_seconds` of 90, the limit is 90 seconds. If neither value is set, there's no limit at all, so consider applying one of your own.